An exit code of 1 from an `ant` CLI command signals to a shell script that the Claude API returned an error. Alongside that code, the CLI writes the error details to stderr in a fixed order. First come the method, the URL and the response status, and the response body follows. For example, asking for an agent ID that no agent has ends this way with a `404 Not Found` status:

```bash
ant beta:agents retrieve --agent-id agent_011CZZVDfwpymJkThABEftc3
```